`cmek_enabled` (admin setting "Encryption keys") reports whether the organization uses a customer-managed encryption key (CMEK), and the Compliance API's `GET /v1/compliance/organizations/{organization_id}/settings` reports it for Claude Enterprise organizations. `compliance_api_logging_enabled` (admin setting "Compliance API") reports whether the organization's activities are recorded for the Compliance API, and it is omitted on plans without the Compliance API. `frontier_data_use_enabled` reports whether the frontier services data use setting is on.